"Rules and why" is a section of the skill template in Anthropic's single agent loop kit, found at `skill/templates/skill-template.md` in the GitHub repository anthropics/single-agent-loop-kit. It is a bulleted list in which every rule comes with its reason. Hard limits appear in the list too, but the tools are what enforce them; the skill records them so the agent can explain an outcome to the user.

```markdown
## Rules and why

- A rule, and the reason for it. Hard limits are enforced in the tools. They are listed
  here so the agent can explain an outcome to the user.
```